Weather station logs are reviewed by parallel Claude agents at a farming co-op. The developer has begun writing a separate checking service with its own queue, and wonders how to match its opinions back to the findings.

Anthropic's orchestration mode example (Claude API, Python SDK, `claude-opus-5-6`) reuses what it already has. Once the first wave of subagents is done, it builds one verification prompt per result and sends them through the same thread pool and `run_one` function, which looks up and records results in a journal file keyed by prompt hash:

```python
results = list(pool.map(run_one, subtasks))
verify_prompts = [
    verify_prompt_for(task, result) for task, result in zip(subtasks, results)
]
verdicts = list(pool.map(run_one, verify_prompts))
```

The output lists each `[agent N: task]` result with its `[verify N]` verdict right after it, counting from 1. Refuted and confirmed results both reach the orchestrating model, which weighs them together. Fan-out multiplies token usage.